The `build-eval` command of the `claude-api` skill, typed as `/claude-api build-eval`, builds an eval for an application powered by Claude. An eval runs the app on a set of example inputs and grades each output. Developers typically want one just before changing the app, for instance by migrating to a new model, rewriting a prompt or adding a tool, because the grades tell them whether the change helped.